An auction house drafts lot descriptions from consignors' notes and large studio photographs, using Claude Opus 4.5. In a trial on Claude Opus 5.6, the same lots use noticeably more tokens, though nothing in the requests changed except the model ID.

Both inputs contribute. After a move from Claude Opus 4.6, 4.5 or 4.1, the same text can take up to about 35 percent more tokens on Claude Opus 5.6, because the tokenizer differs. Photos grow too: high-resolution image support is automatic, and a full-resolution image can use about three times as many tokens.

The developer sorts photos by purpose. Close-ups of hallmarks and signatures stay at full resolution, where the detail matters. Overview shots are downsampled before they are sent. Claude Opus 5.6 costs less per token than Claude Opus 4.5, so the cost comparison has to account for both the lower price and the higher counts.